Code review at a greenhouse-monitoring company turns up a Go tool that won't compile. Its author borrowed field names from a colleague's Java snippet to list the old encryption keys that their Claude-powered alert explainer still depends on.

Those fields belong to the data controls of Enterprise Frontier Safeguards (EFS), the beta feature that holds encrypted copies of covered prompts and responses in a Google Cloud project's Cloud Storage buckets. The beta data controls API on the Claude API returns them, and spelling depends on the language. Java writes `retiredKeys`, but the Go and C# SDKs capitalize the first letter:

- `retired_keys` is `RetiredKeys`
- `retired_buckets` is `RetiredBuckets`
- `expires_at` is `ExpiresAt`

With the names corrected, the tool lists `RetiredKeys` and `RetiredBuckets`, which hold resources that EFS no longer uses for new data. Each must stay working, with its granted access, until its `ExpiresAt` time.